Oskar coaches a debate club and keeps essay texts in a folder on his laptop. His homemade Python loop opens a file, reads it into a string and leaves him guessing what form LlamaIndex wants before Claude can answer questions about it.

`SimpleDirectoryReader` from `llama_index.core` loads documents from a local folder. The Claude Cookbook notebook "RouterQuery engine" (March 1, 2024), which uses Claude Opus 5.5 as its LLM, downloads Paul Graham's essay "What I Worked On" to `data/paul_graham/paul_graham_essay.txt` and then loads it like this:

```python
from llama_index.core import SimpleDirectoryReader
documents = SimpleDirectoryReader("data/paul_graham").load_data()
```

The reader receives the folder path, and `load_data()` returns the `documents` that the notebook passes to `SummaryIndex.from_documents(documents)` and `VectorStoreIndex.from_documents(documents)`. Oskar swaps in the path of his own essay folder and deletes his loop.